A transit analyst is assembling a glossary of route codes to bundle with his reusable reporting instructions. Out of habit he starts it as a Word document, although it is just a list of codes and meanings with no formatting that matters.

Plain text is the better choice. In Claude Desktop for Claude for Government, his bundle is a skill, and in Chat Claude needs **Advanced file analysis in Chat** to open Word, Excel or PowerPoint files within one. Text files, `.md` or `.txt`, are read without that feature. He saves the glossary as `route-codes.md`, and Claude can read it whether or not the feature is available. Reference material whose layout doesn't matter belongs in text this way.